**Human moderation systems: strengths and costs compared with Claude**

Human moderation systems excel at understanding semantic meaning, but they have three drawbacks. They cost even more than traditional machine learning methods, they need time to review content, and they require a workforce fluent in each supported language. Claude offers semantic understanding together with quick moderation decisions. It also addresses a weakness of bag-of-words models and simple pattern matching, which often have difficulty with tone, intent and context.